A tour-bus dispatcher's agent plans one route after another in a single conversation. Each time a route is confirmed, the Python developer wants the history condensed right then. Her request already carries the beta `compact-2026-01-12`, and she assumes that it covers this too.

It doesn't. That beta belongs to server-side compaction. Compacting at a moment you choose is on-demand compaction, which needs the beta `compact-2026-09-04` instead.

With the Claude SDK tool runner (beta), the trigger depends on the language:

- Python: `compact_before_next_turn()`, in `anthropic` 1.7.0 and later.
- TypeScript: `compactBeforeNextTurn()`, in `@anthropic-ai/sdk` 0.127.0 and later.

She checks the package version, switches the beta and calls `compact_before_next_turn()` after each confirmed route. The supported models and platforms are named in the Availability section of `https://platform.claude.com/docs/en/build-with-claude/compaction-on-demand`, so she confirms hers there first.